**I'm automating a "done" signal for agent tasks. Can I key it off the server's push log?** The plan is to watch our self-hosted Claude Managed Agents server for the `git push ref` line and mark the task complete when `outcome` is `ok`.

That signal isn't reliable enough for the job. The `git push ref` log line can report an `outcome` of `ok` even for a push that the Git host rejected, so your automation could close a task whose commits never arrived. Have it look at the branch on the Git host instead, and count the agent's work as saved only after the changes show up there.